**Execution intent in Agent Skill instructions**

Execution intent is what an Agent Skill's instructions tell Claude to do with a bundled script: run it, or read it as reference. The wording should make the choice clear each time a script is mentioned.

- "Run `analyze_form.py` to extract fields" means execute the script.
- "See `analyze_form.py` for the extraction algorithm" means read it as reference.

Both lines point at the same file, and the phrasing signals which use is intended.